**Decision guide: paying for Claude usage in Gumloop through linked billing**

Gumloop is an AI agent platform on which, according to its Claude Marketplace listing, anyone at a company can build and use agents to automate their work. Teams can pick Claude as the model behind those agents. Gumloop supports linked billing, a beta arrangement in which Anthropic bills the customer for the Claude usage that takes place in Gumloop. Four questions show whether it fits.

**1. Who bills your Claude Platform organization?** Linking is available if Anthropic bills that organization directly. When that condition holds, you can link the organization in Gumloop, and Anthropic then bills you for the Claude usage there.

**2. How do you want to pay Anthropic?** There are two choices. A customer can use an existing Anthropic commitment, or can pay as you go.

**3. Are you counting on credits?** Some credits can't be used with linked billing, so do not assume that a credit balance will cover Claude usage in Gumloop.

**4. Does Gumloop charge you a subscription?** Any subscription that Gumloop charges is billed separately. Linking covers the Claude usage and leaves the subscription as its own charge.

Billing determines who sends the bill, while control over spending is a separate feature of the platform. In Gumloop, IT controls how much agents can spend, along with which models they use, what data they can access and what actions they can take. The listing names access, approved tools, models, data movement and spend as things that can be controlled across the company.